**Agent SDK callback hooks on `UserPromptSubmit`**

An Agent SDK callback hook registered on the `UserPromptSubmit` event, which runs before Claude processes a prompt, blocks the prompt if it reaches its timeout. The block message names the hook and the timeout. The reasoning is that such a callback can be acting as a policy gate, and a policy gate must not fail open. Only that prompt is stopped; the session itself continues.